A backend engineer at a print shop wants his Model Context Protocol (MCP) server to ask a customer for a paper size mid-order. He plans to send a numbered list of questions and match answers by position.

Multi Round-Trip Requests (MRTR), the ask-and-retry pattern in the MCP 2026-07-28 specification, uses an `InputRequests` object instead. It is a map: the keys are string identifiers that the server assigns, and the values are request objects such as `ElicitRequest`, `CreateMessageRequest` or `ListRootsRequest`, each shown with a `method` and `params`.

```json
{
  "paper_size": {
    "method": "elicitation/create",
    "params": {
      "mode": "form",
      "message": "Which paper size?",
      "requestedSchema": {
        "type": "object",
        "properties": { "size": { "type": "string" } },
        "required": ["size"]
      }
    }
  }
}
```

He chooses `paper_size` himself, and each key MUST be unique within the scope of the request.